Priya, a frontend developer at an online tutoring company, dropped Zoom's prebuilt video interface into a lesson page, and it fails without an obvious cause. She is tempted to open the network tab and trace everything from scratch.

A faster first move is the UI Toolkit 5-Minute Preflight Runbook, found at `skills/ui-toolkit/RUNBOOK.md` in the partner-built Zoom plugin inside the anthropics/knowledge-work-plugins repository. The runbook is a checklist intended for use before deep debugging, and its purpose is to catch the most common Zoom UI Toolkit failures quickly. Priya can walk through its checks in order: token source, basic config, framework constraints, CSS and lifecycle, deployment paths, and quick probes. A fast decision tree then matches her symptom to a likely cause.